A single skill should run on Claude and on other AI platforms alike, in Anthropic's view, which compares this portability across tools and platforms to MCP. Not every skill aims for it, since some are built to make full use of what one platform can do, and the compatibility field is where an author can record that. The belief in portability is why Anthropic published Agent Skills as an open standard.